**Ran the schannel fix for `CRYPT_E_NO_REVOCATION_CHECK` exactly as written with github.com, but our repo is on an internal git server. Hit Retry, same error.**

The address has to match your server. For a Claude Desktop on 3P marketplace entry with `"source": "git"`, replace `https://github.com/` in both commands with `https://`, then the host name and any port from the entry's `url`, then a closing slash. On each Windows device, in a terminal opened as an administrator:

```powershell
git config --system http.https://git.example.com:8443/.sslBackend schannel
git config --system http.https://git.example.com:8443/.schannelCheckRevoke best-effort
```

Should the error remain after you click **Retry** on the **Plugins** page, compare the address with the entry's `url` again. Git gives no warning when the two don't match.